A data analyst, Grace, needs the latest state of an Artifact that a teammate keeps updating. She knows the Artifact's ID but has no idea which version is newest, and she would rather not track version numbers.

Download Code Artifact Content in the Claude Compliance API needs only the Artifact's ID:

```
GET /v1/compliance/apps/code/artifacts/{artifact_id}/content
```

It streams the Artifact's current content as the response body. The data comes in chunks and the response carries no `Content-Length`, so Grace's code cannot learn the size from that header and should read until the stream finishes. If she later needs one specific version instead of the current content, a separate route takes a version ID: `GET /v1/compliance/apps/code/artifacts/{artifact_id}/versions/{version_id}`.